The operations director of a mid-sized furniture chain has three small AI experiments running: one in customer email, one in product descriptions and one in stock reports. None of them talks to the others, and she wonders why the company as a whole has barely changed. Anthropic's guide "The Enterprise AI Transformation Guide for Retail" addresses this pattern directly. It argues that moving beyond isolated pilots to AI-native operations requires reimagining entire workflows around AI capabilities, rather than implementing point solutions, meaning single tools bolted onto one task. The guide also describes how adoption spreads: organizations that achieve breakthrough results in one function use those wins to catalyze adoption across the enterprise. For her, that means redesigning one whole workflow first, then using its results to bring the other departments along.